**Could you walk me through one realistic pause, field by field? Abstract descriptions aren't clicking for me.**

Take a request to `claude-opus-5-6` for a 20,000-word guide to SQL indexes, with `max_tokens=32768` and Resumable Messages enabled (a Claude API beta, header `resumption-2026-10-08`). In this example the model finishes a `thinking` block, starts a `text` block, and reaches `max_tokens` inside it. The relevant fields of the response are:

```json
{
  "content": [{ "type": "thinking", "thinking": "", "signature": "EqQBCgIYAhIM..." }],
  "incomplete_content": [{ "type": "incomplete_text", "text": "An ind", "citations": null }],
  "stop_reason": "max_tokens",
  "stop_details": {
    "type": "max_tokens",
    "resumption": { "type": "available", "token": "Er0BCkYIBxgC..." }
  }
}
```

The finished `thinking` block is in `content`, and the partial text is in `incomplete_content`, which you don't send back. `stop_reason` and `stop_details.type` both say `"max_tokens"`. The `available` token lets a later request continue the turn.